Memory features, compaction, projects or workspaces, larger context windows, and multi-agent workflows share one purpose, according to Claude Academy's AI Capabilities and Limitations course. Each addresses the limit of the context window, the fixed-size workspace that an AI model can attend to. That limit behaves like a cliff, where things work until they don't, and these product features exist to push the cliff further out.